**Kinds of Claude connectors**

*How many kinds of connectors does Claude have? What's the difference?*

There are two: web connectors and desktop extensions. Both give Claude access to tools outside the conversation, and they differ in where those tools run.

Web connectors link Claude to cloud services and applications. Google Drive, Gmail, Notion, Slack, Asana, Linear and Stripe are examples, and there are many more.

Desktop extensions run locally on your own computer through the Claude Desktop app, which gives Claude access to local files and native applications. They need that desktop app, so the web interface alone won't run them. Anthropic's connectors directory lists both types.